**When `platformOverrides` gets a `managedMcpServers` entry dropped**

`platformOverrides` in a local `managedMcpServers` entry gives per-system values under `win32`, `darwin` and `linux`. As of Claude Desktop v5.1231.0 (2026-11-10), an entry with no `command` of its own was dropped on every device in two cases. In the first, one of those three systems had other values, such as `args`, but no `command`. In the second, `platformOverrides` held some other name, such as `windows`, unless all three systems had a `command`. If the app drops every entry in the list, it blocks plugins' MCP (Model Context Protocol) tools.